Launch is a week away for a legal research service that uses Claude, through the Claude API, to condense court opinions. Automated scores look good. The developer still wants qualified people to look at the output, but the first proposal, having attorneys read all 5,000 test summaries, would consume the budget and miss the date.

Human evaluation belongs in the plan at a smaller size. Legal experts can judge the quality of generated summaries, in addition to writing the reference summaries that generated ones are compared against. At scale this review is expensive and time-consuming, so it is often carried out on only a few summaries, as a validation check before deploying to production.

The developer picks a handful of generated summaries for the attorneys to assess before release. Other metrics, such as ROUGE, BLEU, contextual embedding similarity and LLM-based grading, can fill out the rest of the evaluation.